# Who does what when a Managed Agents sandbox is self-hosted

Claude Managed Agents, a beta feature of Claude Platform, runs an agent's tools inside an environment. The environment's `config.type` is either `cloud` or `self_hosted`. The agent loop stays on Anthropic's orchestration layer in both cases. The setting decides who operates the container where bash commands, file operations and code execute.

With `cloud`, Anthropic manages the container's lifecycle, its hardening and its networking. With `self_hosted`, all three become your job. Run the container as a non-root user, make its root filesystem read-only, and drop Linux capabilities. The sandbox can reach whatever your VPC or firewall permits.

Two tools fall outside that network boundary. `web_search` and `web_fetch` execute on Anthropic's servers under either environment type, so a firewall rule on your side has no effect on them. You limit them in the agent toolset, either by turning them off or by setting `allowed_domains` or `blocked_domains` on each tool.

Owning egress also costs you one credential type. A vault `environment_variable` credential works in a `cloud` environment because Anthropic substitutes the secret as traffic passes through Anthropic-managed egress. A self-hosted sandbox sends its traffic through your network, which leaves no point at which to make the substitution, so these credentials are not yet supported there. MCP credentials or a custom tool that runs on the host side take their place.

The built-in tools come from a different place as well. A `cloud` environment gets them through `agent_toolset_20260401`. In a `self_hosted` environment they are supplied by your worker, the process that claims work from Anthropic's queue and executes tool calls. The worker offers the default set of the SDK's `EnvironmentWorker`, the set from `beta_agent_toolset(env)`, or the fixed set of the `ant` CLI.